**I kept my first Claude API cost lever and reverted the second. What is the reference point for the third?**

Measure it against the configuration that includes the first lever, because that is the last one you kept. The original baseline serves only the very first lever. After that, the reference advances each time a lever survives its eval and stays where it is when one gets reverted. Your clean rollback was possible because the second lever (a lever being a single cost change, such as caching or an effort setting) lived in its own diff. Keep that habit: with one lever per diff, a revert removes exactly one change, and any shift in pass rate or cost per task can be traced to it.